If an employee has been underperforming for a year, what changed? This "why now" question should have a documented answer. Alongside it come three checks that matter most for performance terminations: that written warnings, a performance improvement plan or feedback documents exist, that they tell a consistent story, and that nothing written, like a recent positive review, bonus or promotion, contradicts the reason given. Together these make up the documentation check, Step 5 of `/termination-review` in the employment-legal plugin of Anthropic's claude-for-legal repository.